Before launching a scholarship finder, a developer wants a lookup table that turns each possible page-reading failure into a helpful message for students.

The Claude API's web fetch tool reports failures in a 200 response, as an `error_code` inside a `web_fetch_tool_result_error` object. Ten codes exist:

* `invalid_tool_input`: invalid input, such as a malformed URL or non-HTTP(S) scheme
* `url_too_long`: over 250 characters
* `url_not_allowed`: blocked by domain filtering or Anthropic-side restrictions
* `url_not_in_prior_context`: not seen earlier, or seen only in sources that `url_sources` excludes
* `url_not_accessible`: HTTP error while fetching
* `too_many_requests`: rate limit exceeded
* `unsupported_content_type`: content type not supported, though the supported set can expand without notice
* `content_too_large`: a PDF exceeds request limits, or content that isn't text, HTML, or PDF doesn't fit the context window
* `max_uses_exceeded`: maximum tool uses exceeded
* `unavailable`: internal error